**I assumed `tool_removal` was a standalone feature every Claude model understands. My teammate says otherwise. Who's right?**

Your teammate. `tool_removal`, like `tool_addition` and `clear_at`, comes with mid-conversation `role: "system"` messages. A model that isn't listed on the Mid-conversation system messages page does not accept those messages, and it doesn't accept these three either. Claude Sonnet 5 is an example of such a model.

If your router sends a turn to one of them, leave the system messages out of that model's requests and put the tools and instructions still in force in its top-level `tools` and `system`. Keep the messages in your stored history for models that do accept them.